**Q: The images from my data source come in wildly different aspect ratios, and my MCP widget's cards look uneven. How should I handle them?**

Normalize the shapes on the server first, then constrain them in CSS. That is the advice of the `build-mcp-app` skill in Anthropic's `mcp-server-dev` plugin for data sources with wildly varying aspect ratios. MCP app widgets can't load remote images reliably, so the server fetches images and inlines them as `data:` URLs. Before that fetch, rewrite each image to a predictable variant, for example a square-bounded one. In the widget, give the image container a fixed `aspect-ratio` together with `object-fit: contain`, so that everything sits centered.